Every week, a recruiter copies the same fields from hundreds of job postings. She wants a repeatable extractor, a way to check its output before relying on it, and a way to run it over the full list.

The Agent Builder skill of the Nimble plugin for Claude lets users create, refine and publish reusable extraction agents for recurring data needs. It searches existing agents first, so one that already fits can turn up before anything new is built. It supports interactive testing with schema previews, which let her see the structure of the extracted data while she refines the agent. For large-scale runs, meaning 50+ items, it can generate batch scripts, and her list of hundreds is in that range.